**Which flags does `ant apply` take?**

`ant apply` is the Anthropic CLI command for keeping Claude Platform agents, environments, skills, memory stores, vaults and deployments as version-controlled files. It accepts these six flags:

- `--dry-run`
- `--yes`
- `--force`
- `--prune`
- `--upgrade`
- `--lock-file`

Each one goes after the command, for example:

```
ant apply --dry-run
```

The `ant apply` page on platform.claude.com describes these flags together with the file layout per resource kind, path references between files, the `claude-lock.json` file and the CI setup. Read it for the exact behavior of a flag before adding that flag to a pipeline.